**A colleague told me Haiku is always the answer for ticket classification on the Claude API. Our tickets are highly technical and we sort them into a very long list of categories. Is he right?**

Not always. Claude Haiku 5.5 (`claude-haiku-5-5`) fits ticket routing well as the fastest and most cost-effective current Claude model, but three conditions can justify choosing the larger Sonnet model instead: the problem calls for deep subject matter expertise, it has a large volume of intent categories (the labels a ticket can receive), or it requires complex reasoning.

Your case appears to meet the first two, so Sonnet is a reasonable option. The final choice still rests on how you balance cost, accuracy, and response time.